After every workspace has stopped using a customer-owned storage bucket in the Enterprise Frontier Safeguards beta, the customer still has to keep both the bucket and Anthropic's access to it. The Claude Console calls this state **Draining**, for Amazon S3 and Google Cloud Storage buckets alike. A separate state covers a storage destination that can't be used because Anthropic is finishing a delete of it, and its name is **Deleting**.